**Honoring `tab_id` in driver members**

`tab_id` is binding: any member (browser action) that takes it must act on the tab it names. The rule holds for every such member in a custom driver for Claude's browser toolset, in beta in the Python and TypeScript SDKs. A companion rule governs the state report that `_browser_state` (TypeScript: `browserState`) returns. Whenever the browser has any tab open, the report must show exactly one tab as active.